Eight tools are available to the agent in Anthropic's minimal chat demo for the Claude Agent SDK. Bash is one; Read, Write, Edit, Glob and Grep are five more; WebSearch and WebFetch complete the set. When a tool is being used, the server sends the client a `tool_use` WebSocket message with its `toolName`. The demo with this tool list is Simple Chat App, in the GitHub repository anthropics/claude-agent-sdk-demos.